# How to add your own skill in Claude Desktop (Claude for Government)

A skill is a reusable set of instructions that Claude loads when a task matches it. These steps work only if your Claude for Government administrators let members create skills.

**Write or upload from the skills page**

1. Open **Plugins > Skills** (**Customize > Skills** on earlier versions of Claude Desktop).
2. Click **Add**.
3. Choose **Create a plugin** to write a skill, or **Upload plugin** to upload a skill file.

**Save a workflow while you work**

In the middle of a task, you can ask Claude to save the workflow as a skill.

**Convert instructions that you already have**

1. Give the instructions to Claude in Chat.
2. Ask Claude for a file named `SKILL.md`.
3. When Claude shows the file in the conversation, select **Save plugin** on it.

On Windows, saving or updating a skill through Chat in this way requires Claude Desktop 4.16336.0 or later.

**If the buttons have other names**

Claude Desktop versions earlier than 19.39161.0 use different labels. Select **Create a skill** where these steps say **Create a plugin**, **Upload skill** where they say **Upload plugin**, and **Save skill** where they say **Save plugin**.

**Where the skill ends up**

A skill that you create or upload is kept on the device where you added it. It is available only on that device unless you move it to another computer.